**How to fill a lease-tracking table from Claude's summaries (Python SDK)**

A property company wants one table row per sublease. Three lines from Anthropic's legal summarization prompt make Claude's output suitable for that.

1. **Request tagged sections.** "Provide the summary in bullet points nested within the XML header for each section", followed by a sample `<parties involved>` block, gives all summaries one structure that code can split afterward.
2. **Define the blank.** Have Claude note "Not specified" for information the agreement does not explicitly state.
3. **Drop the introduction** with "Do not preamble."

```python
import re
import anthropic

client = anthropic.Anthropic()

def summarize_document(text, details_to_extract, model="claude-opus-5-6", max_tokens=16000):
    details = "\n".join(details_to_extract)
    prompt = f"""Summarize the following sublease agreement. Focus on these key aspects:

{details}

Provide the summary in bullet points nested within the XML header for each section. For example:

<parties involved>
- Sublessor: [Name]
// Add more details as needed
</parties involved>

If any information is not explicitly stated in the document, note it as "Not specified". Do not preamble.

Sublease agreement text:
{text}
"""
    response = client.messages.create(
        model=model,
        max_tokens=max_tokens,
        system="You are a legal analyst specializing in real estate law, known for highly accurate and detailed summaries of sublease agreements.",
        messages=[{"role": "user", "content": prompt}],
    )
    return next(block.text for block in response.content if block.type == "text")

def parties_section(summary):
    return re.search(r"<parties involved>(.*?)</parties involved>", summary, re.DOTALL)
```

The call defaults to Claude Opus 5.6 with a 16000-token limit, and the `next(...)` expression returns the first text block in the response.

If the cells turn out too wordy for a table, edit the prompt. Its wording can steer Claude toward brevity or length, toward plain or technical vocabulary, and toward an overview or a fine-grained account.